# Design note: a schema-based extraction service on Claude Fable 5.2

**Scope.** The service calls the Claude API with structured outputs, which constrain responses to a JSON schema, alongside thinking and strict tools (`strict: true`). It runs on Claude Fable 5.2, one of the earlier models for this feature. That group consists of Claude Mythos Preview and all models with a version number of 5.5 or lower.

**Model routing.** The service must not drift onto a later model, where structured outputs work differently. A request that carries a schema crosses from the earlier group to a later model only when that model is named explicitly, either in `model` or in a `fallbacks` entry for server-side fallback. Neither a model alias nor `fallbacks: "default"` causes the move. We therefore allow both, and we require review for any change that writes a later model's name into those two places.

**Thinking.** On Claude Fable 5.2, the API compiles the schema into a grammar whose state resets between sections of the response. Thinking is consequently unconstrained by the schema, and the service does not parse it as schema-shaped JSON.

**Truncated JSON.** The troubleshooting entry "The JSON is cut off" includes notes about leaving room for twice the output, about output that the response doesn't return, and about stopping before the limit. All three describe only models later than Claude 5.5, so our design does not depend on them.

**Tool execution.** From "A strict tool call is missing or cut off," we adopt a single rule: tools run only at the `tool_use` stop reason. The remainder of that entry describes later models.